Tomás maintains a mobile back end that shows an agent's activity a screenful at a time. Each request for a thread's history brings back far more entries than the phone needs, while a colleague running a bulk export wants to ask for 5,000 entries in one go.

Both questions come down to the `limit` query parameter of List Session Thread Events, a beta endpoint of Claude Managed Agents on Amazon Bedrock. This optional parameter is an int32 that sets the maximum number of results per page. Its default is 1000, and its maximum is also 1000, so leaving it out already gives the largest page allowed.

Tomás asks for smaller pages:

```
GET /anthropic/v1/sessions/{session_id}/threads/{thread_id}/events?limit=50
```

His colleague cannot raise `limit` above 1000. The export has to fetch further pages by passing each response's `next_page` cursor as the `page` query parameter.